Business Associate Agreements (BAAs) are the contracts HIPAA requires before a vendor can handle protected health information (PHI). Curative, a health insurer that builds agents on Claude, said in a November 2026 claude.com article that signing them has gotten easier. CTO Isaac Turner said, "Anthropic especially has been very good about getting HIPAA-compliant versions of the latest services out very quickly," and added, "We've been able to onboard these new technologies very quickly despite it being regulated."